Franchise owners in a bakery chain request monthly packets from a reporting tool: a sales spreadsheet, five slides, and a short memo on margins. Head office staff currently rework each packet, removing sections that nobody asked for and polishing the rest before sending it out.

This is enterprise workflow territory, one of the areas in which Claude Fable 5 improves on Claude Opus 4.8. On financial analysis, spreadsheets, slides, and documents, Claude Fable 5 follows instructions, stays in scope, and produces professional-grade output.

Those three qualities line up with the staff's complaints: instruction following covers the requested format, staying in scope covers the unwanted sections, and output quality covers the polishing. The developer can move the tool to Claude Fable 5 and state plainly what each packet should contain.